**Thinking, effort, and tool choice settings on Claude Opus 5.6**

Thinking, effort, and tool choice are three groups of request settings that Claude Opus 5.6 accepts in the same form as Claude Opus 5.5. Code being migrated can keep them as written. The model itself is built for long-running agentic coding and knowledge work. On a cloud platform, the first migration step is to check that platform's model ID and setup. Accepting the same effort levels doesn't mean each level produces an identical amount of thinking on the two models.